Beekeeping club members receive a long PDF newsletter each month, and the club's volunteer programmer wants a short digest of it. Her Java attempt extracts the text with a separate library and pastes it into the prompt string.

The Claude API accepts the PDF itself as document input. With the Claude Java SDK, build a `DocumentBlockParam`, then place it in a single user message alongside the instruction:

```java
DocumentBlockParam doc = DocumentBlockParam.builder()
    .source(Base64PdfSource.builder().data(base64String).build())
    .title("Club Newsletter")  // optional
    .build();
```

```java
.addUserMessageOfContentBlockParams(List.of(
    ContentBlockParam.ofDocument(doc),
    ContentBlockParam.ofText(TextBlockParam.builder().text("Summarize this").build())))
```

The second snippet is a call on the `MessageCreateParams` builder. Each part of the message is a `ContentBlockParam`: `ofDocument` wraps the PDF and `ofText` wraps the instruction. Leaving out `.title(...)` is allowed.